Lena is reviewing a junior colleague's Go code for a weather tool that Claude for Desktop will call. She stops at one question: when the National Weather Service can't be reached, how should the function say so?

The official Model Context Protocol (MCP) weather server tutorial for the Go SDK gives a pattern to follow. A tool's handler, the function that runs the tool's logic, reports this kind of failure in its result. It returns an `mcp.CallToolResult` that holds an explanatory `mcp.TextContent` message and has `IsError: true`. The handler's Go `error` return value stays `nil`:

```go
if err != nil {
	return &mcp.CallToolResult{
		Content: []mcp.Content{
			&mcp.TextContent{Text: "Unable to fetch forecast data for this location."},
		},
		IsError: true,
	}, nil, nil
}
```

The tutorial's `get_forecast` tool repeats this shape for a missing forecast URL, a failed detailed-forecast request and an empty list of periods, each with its own message.